**Q: What counts as spam on the MCP Registry?**

The official Model Context Protocol (MCP) Registry removes spam, with particular attention to mass-created servers that disrupt the registry. Three examples show what qualifies. The first is one server submitted multiple times under different names. The second is a server that does nothing except return a fixed response with some marketing copy. The third is a server whose description is stuffed with marketing copy while the implementation behind it is unrelated. A server that simply does the same thing as another server is a different case, and the registry does not remove it for that overlap.